**`sdkKey` and `token` in the Zoom Cobrowse SDK config**

`sdkKey` and `token` are two options of the config object that is passed to the Zoom Cobrowse SDK constructor. Both are strings. `sdkKey` holds the developer's SDK Key, and `token` holds a JWT token. The Cobrowse SDK API reference in the Zoom plugin, a partner-built plugin in Anthropic's `knowledge-work-plugins` repository, lists them first in its table of config options. The object that carries them is the `config` argument here:

```javascript
const cobrowse = new ZoomCobrowse(config);
```